# A Conversation About Where an MCP Token Goes in Claude Managed Agents

Two developers were wiring an MCP server, an external server that offers tools to an agent, into Claude Managed Agents over raw HTTP. Their agent and session requests carried the beta header `anthropic-beta: managed-agents-2026-04-01`.

**Priya:** I have the server's URL and its credentials. Do both go into the `POST /v1/agents` body?

**Tom:** Only the URL does. The agent describes the server with a `type`, a `name` and a `url`, and you write no auth there. The credentials for that URL are kept in a vault.

**Priya:** Then what does the agent body hold for MCP?

**Tom:** Two entries that have one string in common. The first is the declaration:

```json
"mcp_servers": [
  { "type": "url", "name": "my-tools", "url": "https://my-mcp-server.example.com/sse" }
]
```

The second is an item inside `tools`:

```json
{ "type": "mcp_toolset", "mcp_server_name": "my-tools" }
```

Notice that `my-tools` is both the server's `name` and the toolset's `mcp_server_name`.

**Priya:** And how does the vault get involved?

**Tom:** The session attaches it. `POST https://api.anthropic.com/v1/sessions` accepts `vault_ids`, an array of vault IDs such as `"vlt_abc123"`. The vault you list holds the credentials for the MCP server URL that the agent declared.

**Priya:** Can I create the session first and add the agent afterwards?

**Tom:** No, a session needs an agent that already exists. Create the agent, take the ID from the response, and then send this body:

```json
{
  "agent": "agent_abc123",
  "environment_id": "env_abc123",
  "async_tools": { "type": "enabled" },
  "vault_ids": ["vlt_abc123"]
}
```

**Priya:** I expected `agent` to be an object.

**Tom:** It can be one, as in `{"type": "agent", "id": "agent_abc123", "version": 1}`, but the bare ID string is accepted too.